**Q: Our team uses Claude Platform on AWS. I tried adapting the Anthropic curl call for fetching an environment by swapping the host and keeping the bearer token. What should the AWS version look like?**

The AWS example for the beta Get Environment endpoint authenticates with SigV4 signing (AWS request signatures) and has no bearer token:

```bash
curl https://aws-external-anthropic.$AWS_REGION.api.aws/v1/environments/$ENVIRONMENT_ID \
    -H 'anthropic-version: 2026-10-21' \
    -H 'anthropic-beta: managed-agents-2026-04-01' \
    --aws-sigv4 "aws:amz:$AWS_REGION:aws-external-anthropic" \
    --user "$AWS_ACCESS_KEY_ID:$AWS_SECRET_ACCESS_KEY" \
    -H "x-amz-security-token: $AWS_SESSION_TOKEN" \
    -H "anthropic-workspace-id: $ANTHROPIC_AWS_WORKSPACE_ID"
```

Your region appears twice, in the hostname and in the `--aws-sigv4` value. The access key ID and secret go in `--user`, separated by a colon. The session token travels in the `x-amz-security-token` header, and the workspace ID in the `anthropic-workspace-id` header.